`stream.get_final_message()` returns the message to read structured output from when a 0.x call such as `client.messages.parse(..., output_format=Order, stream=True)` is rewritten for the `anthropic` Python SDK 1.x. The streaming helper supports the same structured-output types as `parse()`, so the Pydantic model `Order` is passed unchanged. Check `stop_reason` before touching `parsed_output`.

```python
with client.messages.stream(..., output_format=Order) as stream:
    message = stream.get_final_message()
if message.stop_reason != "end_turn":
    raise RuntimeError(f"No structured output: {message.stop_reason}")
order = message.parsed_output
```